Hannah, a newsletter editor, is about to take two weeks off. Claude posts a Monday digest that only she acts on, and a Friday status for a project that has already shipped. She wants the first one on hold and the second one gone.

Both are routines in Claude Tag, meaning recurring work that Claude runs on a schedule, and both are managed by telling Claude in the channel. To change or pause a routine, describe the change:

```
@Claude pause the Monday digest until I say I'm back.
```

To stop a routine, name it:

```
@Claude stop the Friday status.
```

Anyone in the channel can make these requests, since routines belong to the channel.